The `--full` and `--redo <section>` arguments let a student revisit setup in the law-student plugin from Anthropic's claude-for-legal repository. `--full` upgrades a quick setup to the whole interview and can be used at any time. `--redo <section>` repeats a single part of the interview.

```
/law-student:cold-start-interview --full
/law-student:cold-start-interview --redo <section>
```